**I keep hearing people mention Claude in Chrome and Claude Cowork together. What changes when you combine them, compared with just using the extension?**

Used alone, the Claude in Chrome extension helps you navigate, extract information and take actions inside your browser. Pairing it with Claude Cowork splits a larger task into two roles. Chrome serves as the research layer, moving through the web and gathering information. Claude Cowork then turns that material into finished files, such as Excel workbooks, PowerPoint decks and formatted reports. You don't have to copy and paste findings from the browser into a document yourself, so web research can end as an Excel model or a comparison deck instead of loose notes.